**What happens when Zoom participant drawing options are omitted**

With position and size left out, a participant's video in a Zoom Layers app lands at `"0px"` for `x` and `y` and takes `"100%"` for `width` and `height`, keeping its aspect ratio. Stacking order falls back to a `zIndex` of `1`; a larger number puts the video on top. The `cutout` option, available from v5.9.3, follows the rendering context's default, and camera-mode mirroring stays off because `cameraModeMirroring` (v5.13.5+) defaults to `false`. The Zoom plugin in anthropics/knowledge-work-plugins lists these as the defaults of the Layers API's `drawParticipant`.

```typescript
drawParticipant(options: DrawParticipantOptions): Promise<GeneralMessageResponse>
```